`self`, `first`, `previous`, `next` and `last` are the five link relations that the pagination reference of the `fhir-developer` skill, in Anthropic's Claude for Healthcare plugin, lists for a FHIR search Bundle. A relation labels a URL in the Bundle's `link` array. `self` is the current page URL, `first` is the first page and `last` is the last page. Two are conditional: `previous` applies if not on the first page, and `next` applies if more results exist.

```json
{
  "relation": "next",
  "url": "https://fhir.example.org/Patient?name=Smith&_count=10&_offset=10"
}
```